Deleting a skill's files in Anthropic's claude-for-legal setup is bounded by four safety rules. The target has to be a community skill that was installed through the Legal Builder Hub. A skill belonging to a first-party plugin must never be removed. Claude has to get confirmation before any files are deleted, and the removal has to be logged. These four rules are written into the Legal Builder Hub's `uninstall` skill.